**I type `/review` all the time, so I put `"review": "off"` under `skillOverrides` in my project settings. The bundled code review skill is still there. How come?**

`/review` is only an alias of the bundled `/code-review` skill, and in user, project and local settings Claude Code matches `skillOverrides` entries against skill names alone. Your entry therefore targets a skill actually named `review` and never reaches `/code-review`. In those three settings sources, key the entry by the skill's own name. Alias keys are honored only in managed settings or in a file passed with the `--settings` flag, from v2.1.260 on, and there they can only restrict a skill further.